`accumulate()` turns on message building for a stream in the Claude API Rust SDK. Events are still delivered to the caller, and the stream also puts together the final message, which `final_message()` later returns. Position matters: the call comes after `create_stream(params)` and before `.await`, so it is part of the expression that opens the stream.

```rust
let mut stream = client.messages().create_stream(params).accumulate().await?;
```